**`/oauth/callback`: the Claude apps gateway redirect URI**

The path `/oauth/callback` on the gateway's host is the redirect URI that you give your identity provider (IdP) when setting up a Claude apps gateway, which Claude Code users sign in to. Register a confidential OAuth/OpenID Connect (OIDC) web application with this single redirect URI:

```
https://<gateway>/oauth/callback
```

Replace `<gateway>` with the gateway's host. After registering, assign the application to the users or groups who should have gateway access.